**Q: Beginner question: how do I know the agent is done with my message, and whether it quit early? I'm streaming a Claude Managed Agents session with async tools in Python.**

Two events end a turn. One is `session.status_idle` with a `stop_reason.type` other than `requires_action`; an idle at `requires_action` means you keep reading. The other is `session.status_terminated`. To detect an early stop, look at `stop_details` on the idle event. It isn't always present, but when it is, its `type` says why the turn stopped early, such as a refusal.

```python
def turn_is_over(event) -> bool:
    if event.type == "session.status_idle":
        if event.stop_details:
            print(f"Stopped early: {event.stop_details.type}")
        return event.stop_reason.type != "requires_action"
    return event.type == "session.status_terminated"
```

Don't wait for an idle before answering tool calls; answer each one when its event arrives.